**Can the laundromat's text bot stay on Haiku?**

Customers of a laundry pickup service send texts like "two bags, Thursday after six." A bot on Claude Haiku 4.5 turns each one into a pickup record, and the owner's developer assumes that reliably shaped records would force a move to another model family.

Claude Haiku 4.5 already supports structured outputs, the Claude API capability that holds a response to a JSON schema so that a normally finished reply parses. Claude Haiku 5.5 does too. In the Sonnet family, support covers Claude Sonnet 5.6, Claude Sonnet 5.5 and Claude Sonnet 5, plus the earlier Claude Sonnet 4.6.

The bot can keep its model and add the pickup schema through `output_config.format`, or call `client.messages.parse()`, which validates the response automatically. If it later moves to any Sonnet or Haiku model named here, structured outputs remain available.